**First week with Claude's Messages API and I got a 429, though I'm only sending a handful of requests a minute. They're long ones. How can that be too many?**

Request count is one of three measures. For each model class, the Messages API limits requests per minute (RPM), input tokens per minute (ITPM), and output tokens per minute (OTPM). Going over any single one produces a 429 error, so a few very large prompts or very long responses can trip a token limit while RPM stays low.

The error describes which rate limit you exceeded, so start there. If the response includes a `retry-after` header, pause for that many seconds before sending the request again. A sharp increase in usage can cause a 429 as well, through ramp limits.